**Q: Product wants our Claude Managed Agents bot limited to about 5,000 reasoning tokens. How do I pass `budget_tokens` to an agent?**

You can't pass it there. `budget_tokens` belongs to extended thinking, a deprecated feature, and setting a thinking budget is possible only on the Messages API. Managed Agents offers no such setting. The control to use is effort, which you set on the agent's model.

Managed Agents handles the thinking mode itself. On Claude 4.5 models it turns on manual thinking with a fixed budget that you can't change, and on newer models it uses adaptive thinking.

The requirement wouldn't map cleanly even on the Messages API, where the budget is a target and not a cap, and only `max_tokens` is a hard limit.